**Telling a scanner about controls it cannot see**

Every environment has controls that are invisible to a scanner reading only the code, and teams wanted a way to describe them, according to Anthropic. Writing down how the code is deployed, the applicable security policies, and whatever a newly arrived security engineer would need to know helps the scanner pass over risks that are already handled. In Claude Security, since October 21, 2026, that information goes in each project's knowledge base.